Two checks matter when installing the Claude API's `ant` CLI from source: the Go version beforehand and `PATH` afterward. Go must be at 1.26.11 or later to run the install:

```bash
go install github.com/anthropics/anthropic-cli/v2/cmd/ant@latest
```

Next, see whether `PATH` includes the directory that received the binary. When it is missing, append it:

```bash
export PATH="$PATH:$(go env GOPATH)/bin"
```

That directory is `$(go env GOPATH)/bin`.